An engineer at an events company is writing the last lines of her bot and wonders how to exit when it may still be in the room.

The Zoom plugin's session-join example for the Zoom Video SDK on Linux shuts down in a fixed order once its GLib main loop ends. It first asks `isInSession()`. If that is true, it calls `leaveSession(false)` and pauses for 500 milliseconds so the leave can complete. Whether or not it had to leave, it then calls `cleanup()`, destroys the SDK object, and deletes the delegate that received callbacks.

```cpp
if (video_sdk_obj->isInSession()) {
    video_sdk_obj->leaveSession(false);

    // Wait a bit for leave to complete
    std::this_thread::sleep_for(std::chrono::milliseconds(500));
}

video_sdk_obj->cleanup();
DestroyZoomVideoSDKObj();

delete delegate;
```

The example includes `<thread>` and `<chrono>` for the pause.